**Q: We're a Claude Console shop. Can I put our Console org ID in `forceLoginOrgUUID` in the Claude Desktop policy and call it done?**

Don't deploy that. In the Claude Desktop policy, `forceLoginOrgUUID` restricts which claude.ai organizations can sign in, and it takes a claude.ai organization ID. Deployed on its own with a Claude Console organization's ID, it locks your people out of Claude Desktop. If your goal is to limit the app to Claude Console sign-in, there's a separate route: on Claude Desktop v4.16336.0 or later, move the app to a third-party (3P) deployment by setting `inferenceProvider` to `anthropic` and `deploymentMode` to `3p` in the policy, with `disableDeploymentModeChooser` set to `true` while any device still runs an earlier version.